**Sorting chats by last update instead of creation**

Chats listed through the Claude API's compliance endpoint `GET /v1/compliance/apps/chats` come back in creation-time order unless the request asks for something else. Last-update order is the only alternative, and it is limited to org-wide queries: the request has to leave out `user_ids[]`, since pairing that user filter with update-time sorting gets rejected. The query parameter behind the choice is `order_by`, set to `updated_at` for update order or left at its default, `created_at`.

```http
GET /v1/compliance/apps/chats?order_by=updated_at&limit=100
```